`ce-user-management-2026-07-13` was the beta header value required for group and custom-role requests when Claude Enterprise user management entered beta in the Admin API on July 14, 2026:

```
anthropic-beta: ce-user-management-2026-07-13
```

Member requests and invite requests took no beta header. Separately from the header rule, an Admin API key holding the `read:org_audit` scope could also call every user-management `GET` endpoint.